Every turn of a language-practice app ends with a note to Claude about the learner's level, sent as a `role: "system"` message. The code removes last turn's note and writes a fresh one, sometimes phrased a little differently, so that only one copy exists at a time.

On Claude models with preserved thinking, that tidy-up does harm. Deleting or rewording a mid-conversation system message makes the thinking that came after it invalid, and the Claude API request can then fail the prefix check with a 400 error.

Two habits solve it on a model that accepts system messages. The app sends a system message only when something has changed, for instance when the learner moves up a level:

```json
{
  "role": "system",
  "content": "The learner is now at intermediate level."
}
```

It then leaves that message untouched for the rest of the conversation.